**Q: The MCP Governance Working Group maintains the Code of Conduct, so I assume I send an incident report to them and they investigate?**

That assumption is wrong. The Model Context Protocol's Governance Working Group maintains the Code of Conduct text and the related reporting and escalation documentation, but it does not receive, investigate, or adjudicate individual incident reports. Those moderation decisions sit outside its scope. What the group wants from incident handling is trend data: its near-term goal is to receive aggregated, anonymised trend reports from whoever performs that handling. Once the reporting and handling path is formalised, the body that handles individual incidents is to share such reports with the group, which will use them to inform policy revision.